The on-demand NBIM webinar with Anthropic and AWS lists three things viewers will learn. The first is the real-world customer story of Norges Bank Investment Management (NBIM). The second is what Anthropic and AWS are seeing in the financial services industry (FSI) and the urgency around AI, including the business impact of financial services use cases. The third is practical implementation frameworks and resources. The session also explores market trends shaping the future of AI in financial services and includes live demonstrations of the technologies involved.